**Since I reach Claude through my Google Cloud project, Google is the one processing my data and it all stays inside Google Cloud, right? I'm on Claude Models on Google Cloud (Anthropic managed).**

No on both counts. Claude Models on Google Cloud (Anthropic managed) is the Claude API run by Anthropic, with Google Cloud handling access and billing, and Anthropic is the data processor for it. Some supporting services process data outside Google Cloud; Anthropic's trust and safety systems are one example.

For retention, this offering applies the same data retention policy as the Claude API. That includes the policy's model-specific requirements, so a retention rule that attaches to a particular model on the Claude API attaches to that model here too.